When a Claude Code command asks which claude.ai connector you mean, the name you give begins with a fixed prefix. That prefix is `claude.ai`, so the connector for Slack is called `claude.ai Slack`. This comes up while using Remote Control, where a connector that needs authentication is authorized from a terminal on the machine running the session. In that terminal, the whole name, prefix included, goes inside quotes as the argument to `claude mcp login`:

```bash
claude mcp login "claude.ai Slack" --no-browser
```